Everything at a ski resort runs on one cloud account, so its avalanche-awareness chatbot reaches Claude through Vertex AI. The developer read that a declined question can be retried on a second model by adding one request parameter, and he wants that behaviour.

That parameter is `fallbacks`, the Claude API's beta server-side refusal fallback recommended for Claude Fable 5.2 (`claude-fable-5-2`) code. Vertex AI doesn't offer it. Neither do Amazon Bedrock or Microsoft Foundry, and the docs don't list it for Claude Platform on AWS.

On all four of those platforms the replacement lives on the client side: register `betaRefusalFallbackMiddleware` on the TypeScript SDK client and leave `fallbacks` out of the request. The difference is where the fallback is handled. With the parameter, the API re-runs the request within the same call; with the middleware, the fallback is set up in the application's SDK client.